**My plan after a refusal: resend the same request, `fallbacks` and all, with the token added whenever the user clicks retry. Good?**

Not quite. For Resumable Messages on the Claude API (beta, header `resumption-2026-10-08`), a refusal whose `stop_details.resumption.type` is `available_on_other_model` has stricter retry rules:

- Send the retry within 5 minutes, so waiting on a user's click is risky.
- Put the token in `resumption.token`.
- Change `model` to one that a fallback credit retry allows.
- Leave `fallbacks` out, even if the first request had it.

If the conversation lives on a message thread, the retry has to carry the full conversation, either in a new create request or without `thread`. You also choose what `messages` holds, which decides whether the other model takes over the turn or starts it again.